Priya leads a backend team on a Team plan, and her developers work in a sprawling codebase where long sessions pull in many files. She remembered that the very large context window for Opus 4.6 had once required extra usage, and she wanted to know whether that still applied in Claude Code, Anthropic's agentic coding tool for the terminal.

It stopped applying with Claude Code 2.1.75. That release added the 1M context window for Opus 4.6 by default for Max, Team, and Enterprise plans. Before 2.1.75, using that window required extra usage. The context window is the amount of material the model can hold in a session at once. Because Priya's organization is on Team, one of the three plans named in the change, her developers got the 1M window for Opus 4.6 by default from that release.